**An inconclusive auto mode test on a self-hosted runner**

After running a file-writing command such as `touch /tmp/auto-mode-check` in an auto mode test session, you may find neither `on` nor `off` in the Claude Code runner's log. That outcome settles nothing about the server-side review. Investigate the runner's warnings, any wrapper script, the proxy or gateway, and the session itself to learn why no `auto mode server check` line was logged. Runner and session must both be on v2.1.341 or later, and any release may reword the line. Self-hosted environments are a public beta for Team and Enterprise plans.